There are two routes to a custom tool's code and credentials when that tool lives on the host of a self-hosted Claude Managed Agents worker (the feature is in beta). One is the model's call to the tool. The other is direct access by code on the same host, including any command the agent runs through `bash`. Only the first route passes through the tool's permission policy, the setting that determines whether a model's tool call runs. The second route is not blocked by the policy.